**Q: For a quick Zoom Cobrowse demo, can't I just have a single "session" user and skip the customer/agent split? Seems simpler.**

That demo would fall short. The zoom-cobrowse-sdk skill, a reference in the partner-built Zoom plugin in the `anthropics/knowledge-work-plugins` repository, says that a demo with only one generic "session" user "is incomplete for real cobrowse operations." The Zoom Cobrowse SDK works with two separate roles. The customer (`role_type=1`) shares their browser session and starts first, receiving a PIN. The agent (`role_type=2`) is the support person who joins second by entering that PIN. Each role gets its own JWT from your backend, so a demo should show both sides of the handoff.